Lena designs training at a consulting firm, and her draft workshop is a list of clever questions to ask Claude. Attendees at the trial session left with good answers and nothing they could send to a client.

Her program is introducing Claude Cowork, and an ideal Claude Cowork task produces a deliverable: a document, a financial model, a research memo, or a formatted report. A task succeeds when the user gets the output they expected, in the form they needed. The shift that an enablement program should drive is from chatting to creating.

Lena rebuilds the workshop around outputs. Each attendee picks one real deliverable, such as a research memo on a client's market, then describes the task, provides context and tools, and defines what good looks like. The closing exercise checks two things: whether the output matches what was expected, and whether it arrived in the needed form.